**Q: Does writing memory in the background cost you accuracy? I assumed async was purely a speed trade.**

Anthropic's own results point the other way. In its guide to the anatomy of effective commerce agents, published September 2, 2026, Anthropic says asynchronous memory writing, where a separate agent reads the conversation and updates the fact store outside the user-facing turn, adds nothing to the conversation's latency. The guide also reports that the approach achieved 13% higher fact recall. That figure comes from Anthropic's internal commerce memory eval suite, so it describes Anthropic's own tests of commerce agents. In those tests the background approach improved recall while keeping the memory work out of the customer's wait.